**Q: How do I open the first RTMS socket to Zoom, and what goes in the first message? I'm on Video SDK and have no meeting UUID.**

The first socket in Zoom RTMS media streaming is the signaling WebSocket. Open it to the `server_urls` address from the started webhook, then send a handshake containing `msg_type: 1`, `protocol_version: 1`, `meeting_uuid`, `rtms_stream_id`, `signature` and `media_type`. Video SDK sessions put their `session_id` in the `meeting_uuid` field. The Zoom plugin for Claude does it this way:

```javascript
const signalingWs = new WebSocket(payload.server_urls);
const idValue = payload.meeting_uuid || payload.session_id;

signalingWs.on('open', () => {
  const signature = generateSignature(
    CLIENT_ID, 
    idValue, 
    payload.rtms_stream_id, 
    CLIENT_SECRET
  );

  signalingWs.send(JSON.stringify({
    msg_type: 1,
    protocol_version: 1,
    meeting_uuid: idValue,
    rtms_stream_id: payload.rtms_stream_id,
    signature: signature,
    media_type: 9
  }));
});
```